Before drafting a product requirements document, a writer needs to know what problem the feature solves and for whom, which user segments it serves, how success will be measured, and whether it has been attempted before. Constraints matter too: technical limits, timeline, regulatory requirements and dependencies. Claude is instructed to collect these answers conversationally, leading with the most important questions rather than presenting them all at once. That instruction comes from the context-gathering step of write-spec, a skill in Anthropic's product-management plugin.